An owner who says "update my brand" is not signing up for onboarding again, so Claude is told to change only look and delivery rather than repeat the full interview. Documents produced earlier keep their old appearance, since the new settings take effect going forward, and Claude must never say that past documents were updated. Both limits appear under "What not to do" in the brand-style skill of Anthropic's Small Business plugin.